**Skill and plugin sync without feature flags**

Automatic sync brings the skills and plugins enabled for a claude.ai account into Claude Code terminal sessions. It doesn't work while Claude Code skips fetching feature flags from Anthropic, with one exception: on v2.1.341 or later, sync is still possible if only `DISABLE_TELEMETRY` or `DO_NOT_TRACK` turned fetching off. The other sync requirements for skills and plugins still apply. With fetching off, `claude plugin details` also omits a plugin's permissions, and no permissions warning appears when a plugin is installed or enabled.